**A colleague's code just calls `Anthropic()` with nothing in the parentheses, yet it authenticates through Workload Identity Federation. How? I believed credentials had to be passed in.**

Passing them in is one of two supported options. An Anthropic SDK client for Workload Identity Federation can take explicit credentials in its constructor, or it can take no arguments and find credentials itself, in environment variables or in the active profile.

The search follows a fixed precedence order, and the first source that yields a credential wins:

1. Constructor arguments
2. `ANTHROPIC_API_KEY` / `ANTHROPIC_AUTH_TOKEN`
3. An explicit `ANTHROPIC_PROFILE`
4. The federation environment variables
5. The implicit active profile

To see which source your colleague's setup resolves to, run the CLI command `ant auth status` from inside the workload.